**Briefing: the `settings` block of a Claude Tag Slack workspace**

In the Anthropic Terraform provider, the data source `anthropic_beta_claude_tag_slack_workspace` exposes a read-only `settings` block with six members: `enabled`, `environment_id`, `guest_policy`, `instructions`, `model` and `reply_mode`. A companion block, `sources`, reports for each setting the settings level that supplied its value. Four of the members accept more than one form of value.

**`environment_id`** is a string with two possible kinds of value, told apart by prefix. A value starting with `env_` is the environment that Claude's sessions run in. A value starting with `ccpool_` identifies a self-hosted runner pool.

**`model`** names the model Claude uses. It may be a model identifier or the name of a model line. When no settings level sets it, Claude uses the product's default model.

**`guest_policy`** describes what Claude does in a channel while a Slack guest is in it. It has three nested attributes: `allow`, `channel_only` and `restrict`.

**`reply_mode`** describes how Claude takes part in a channel, and it has four nested attributes: `always_awake`, `automatic`, `mention_only` and `thread`. On a workspace it is always null, because only a channel stores a reply mode and no settings level passes one on.

The two remaining members are simpler in shape. `enabled` is a Boolean for whether Claude is on, and `instructions` is a string of instructions for Claude.